Engineers commit more readily to a shift in priorities when they understand the reason, so an update for them should state why the change happened. That claim belongs to Anthropic's stakeholder-update skill, found in the Product Management plugin. Its other tips for this audience are to include links to particular tickets, PRs and documents, to name blockers plainly along with the effort to clear them, and to avoid wasting engineers' time on matters unrelated to their work.